**Q: No token means Claude finished its answer, right? I plan to treat every tokenless response as a success and execute whatever tool calls it contains.**

That assumption is wrong in two ways. In Resumable Messages, the Claude API beta (`resumption-2026-10-08`) that spreads one assistant turn across several requests, a missing `available` token only tells you to stop resuming. It doesn't tell you how the turn stopped, and `stop_reason` does. Six values each need handling specific to that stop reason: `tool_use`, `refusal`, `model_context_window_exceeded`, `max_tokens`, `server_timeout` and `pause_turn`. A response can therefore stop at `max_tokens` and still carry no token.

Running every tool call is also unsafe. When `stop_reason` is `refusal`, don't run the tool calls of that response.